A developer at a language school is writing a Windows program that joins Zoom lessons and records them to disk. She needs to know whether Zoom's background conversion to MP4 ever began, so that the program can wait for it before quitting.

The partner-built Zoom plugin in Anthropic's knowledge-work-plugins repository shows one way in the complete integration example of its local-recording guide for the Zoom Meeting SDK on Windows. `main()` calls `LoadConfig()` and `InitSDK()`, then runs a Windows message loop. On each pass it looks for `zTscoder.exe`, the encoder that Zoom uses after `StopRecording()`, and sets a flag when it finds the process. `IsProcessRunning` is a helper from the same guide that scans running processes by name.

```cpp
LoadConfig();
InitSDK();

MSG msg;
const std::wstring encoderProcess = L"zTscoder.exe";

while (!g_exit && GetMessage(&msg, nullptr, 0, 0) != 0) {
    TranslateMessage(&msg);
    DispatchMessage(&msg);

    if (IsProcessRunning(encoderProcess)) {
        encoderHasStarted = true;
    }
}
```